Nobody watches the agent that reconciles supplier invoices for a restaurant group, so its developer plans a small handler: whenever a turn stops for making too many tool calls, nudge it along.

The nudge itself is simple. After a turn in self-hosted Claude Managed Agents ends with `tool_use_limit_reached_error`, the client sends a `user.message` and the session continues. A person can send it, or code can.

Code needs a safeguard. A client that answers the error automatically should set a session budget, because without one the session can spend an unlimited amount. The budget's amount is in cents, so "500" is $5.

The handler should also read the error's message. If it begins with `This turn stopped because 5 model responses`, replies ran out of room during a tool call, and the follow-up should ask for the work in smaller pieces.